**Prompt caching covers the documents behind Claude citations, not the citation blocks**

Prompt caching in the Claude API works with citations, the feature that returns the passages supporting Claude's claims, but only for input. Documents supplied in the request can be cached. Citation blocks that Claude generates in a response cannot be cached directly. The placement recommended for performance is `cache_control` on each top-level document content block:

```json
{
  "type": "document",
  "source": {"type": "text", "media_type": "text/plain", "data": "Plain text content..."},
  "citations": {"enabled": true},
  "cache_control": {"type": "ephemeral"}
}
```